**What does "adaptive" actually mean for Claude's thinking? Do I have to guess in advance how much reasoning each prompt needs?**

You don't. Thinking is Claude's internal reasoning before its answer, and in adaptive mode Claude decides dynamically whether to think and how much. It is the recommended mode for Claude 4.6+ models.

You still get a say through the `effort` parameter, which you combine with adaptive thinking to trade cost against quality. In the Anthropic Go SDK, adaptive mode is chosen with the `OfAdaptive` field of `anthropic.ThinkingConfigParamUnion`, passed as `Thinking` in `MessageNewParams`, and effort is `Effort` under `OutputConfig`. Models older than Opus 4.6 and Sonnet 4.6 use a fixed budget instead, via `anthropic.ThinkingConfigParamOfEnabled(N)`.